The learner needs check in the k12-lesson-differentiation skill (anthropics/k12-teacher-skills, Anthropic's GitHub repository) is a silent scan that runs every time before anything is generated, even when the scope of the request is already specified. Claude looks through the conversation for English language learner (ELL) levels, WIDA levels, individualized education program (IEP) goal areas, 504 accommodations or specific student needs. Whatever it finds goes into the tier design, especially the Below tier. The skill also says to write "home language" rather than a particular language unless the teacher names one.